Web fetching and web searching are switched off for a sample contract reviewer on Claude Managed Agents (beta), an agent that reads large sets of contracts through workflow runs of many agents. The toolset's default permission policy is `auto`. One `tools` entry of type `agent_toolset_20260401` expresses both choices, shown in Python next to the workflow setting (a type not offered on Amazon Bedrock):

```python
tools=[{"type": "agent_toolset_20260401",
        "default_config": {"permission_policy": {"type": "auto"}},
        "configs": [{"name": n, "enabled": False} for n in ("web_fetch", "web_search")]}],
multiagent={"type": "multiagent_20261001", "workflows": {"type": "enabled"}},
```